Exactly one login method, no more and no fewer, is the rule when a self-hosted Claude Managed Agents server holds vault credentials in HashiCorp Vault (`secret_store.type: hashicorp_vault`). The candidates are `approle`, `kubernetes` and `token_file`. If a separate process such as Vault Agent maintains a current Vault token in a file, the last of these fits. Give the server that path in `secret_store.token_file`, whose environment variable is `CMA_SECRET_STORE__TOKEN_FILE`.